# How to list who a member-owned Plugin is shared with

These steps use curl against the List Plugin Shares endpoint of the Claude Plugins API, which serves Claude Enterprise organizations only. It excludes Claude Platform (Claude Console) organizations and organizations with HIPAA readiness enabled.

**1. Get a suitable key.** Use an Admin API key that has the `read:plugins` or `read:org_audit` scope, or a Compliance Access Key that has `read:compliance_org_data`. The `read:compliance_org_data` scope works only while the Compliance API is enabled.

**2. Find the Plugin's ID.** It is prefixed `plugin_`, and the Plugin must be member-owned. Store it in `PLUGIN_ID`.

**3. Send the request.**

```bash
curl https://api.anthropic.com/v1/organizations/plugins/$PLUGIN_ID/shares \
    -H 'anthropic-version: 2026-10-21' \
    -H "Authorization: Bearer $ANTHROPIC_API_KEY"
```

No beta header appears here. The endpoint accepts `anthropic-beta: ce-plugins-2026-09-01` but does not require it, and a request that leaves it out has to send `anthropic-version`.

**4. Read the result.** The response lists the shares that the Plugin's owner has given to the whole organization, to an RBAC Group, or to a single member, ordered from the latest grant to the earliest.

**5. Fetch the remaining pages.** A page holds 20 shares unless `limit` asks for another number from 1 to 100. When `next_page` in the response is a string instead of null, pass it back as `page`, a parameter that accepts up to 2048 characters:

```bash
curl -G https://api.anthropic.com/v1/organizations/plugins/$PLUGIN_ID/shares \
    --data-urlencode "page=$NEXT_PAGE" \
    -H 'anthropic-version: 2026-10-21' \
    -H "Authorization: Bearer $ANTHROPIC_API_KEY"
```